**Questions and answers on the sox-testing skill's vocabulary**

*What is the skill?* It is part of the Finance & Accounting plugin in Anthropic's GitHub repository anthropics/knowledge-work-plugins, producing sample selections, testing workpapers, control assessments and testing templates for SOX 404 internal controls over financial reporting.

*Which control areas does it accept?* The values are `revenue-recognition` (order-to-cash), `procure-to-pay` or `p2p` (procurement and AP), `payroll`, `financial-close` (period-end close and reporting), `treasury` (cash management), `fixed-assets`, `inventory`, `itgc` (IT general controls for access, change management and operations), `entity-level` (entity-level and monitoring controls) and `journal-entries`. A specific control ID or name is also accepted.

*How do the control types differ?* Automated controls are system-enforced, with no manual intervention. Personnel using judgment perform manual controls. IT-dependent manual controls are manual but rely on system-generated data.

*What does CEAVOP stand for?* It is the mnemonic for assertions: Completeness (all transactions recorded), Existence/Occurrence (transactions actually occurred), Accuracy (amounts correctly recorded), Valuation (assets and liabilities properly valued), Obligations/Rights (rights to assets, obligations for liabilities) and Presentation/Disclosure (properly classified and disclosed).

*Which conclusions can a workpaper reach?* The template lists five:

- Effective: operated effectively with no exceptions.
- Effective with exceptions: operated effectively, and the exceptions are isolated.
- Deficiency: did not operate effectively.
- Significant Deficiency: the deficiency is more than inconsequential.
- Material Weakness: a reasonable possibility of a material misstatement not being prevented or detected.

*Can the output go straight into audit files?* It should not. The skill does not provide audit or legal advice, and qualified financial professionals should review its workpapers and assessments before use in audit documentation.